**Which Zoom Video SDK callback carries which audio**

Three kinds of raw audio can reach a Windows application built on the Zoom Video SDK, and each has its own callback. Everyone in the session combined into a single stream arrives through `onMixedAudioRawDataReceived`. A single user's audio arrives through `onOneWayAudioRawDataReceived`. Sound from a screen share comes through `onSharedAudioRawDataReceived`. An application receives them by overriding these methods in a class derived from `IZoomVideoSDKDelegate`, where their signatures take this form:

```cpp
void onMixedAudioRawDataReceived(AudioRawData* data)
void onOneWayAudioRawDataReceived(AudioRawData* data, IZoomVideoSDKUser* user)
void onSharedAudioRawDataReceived(AudioRawData* data)
```